**Q: As far as I can tell, the Ramp Data MCP has a vendor profile tool but nothing for comparing vendors. Did I miss one?**

You did, because a comparison tool is on the list. The Ramp Data MCP, which lets Claude users access Ramp Data, has three Ramp Rate vendor tools:

- `ramp_rate_resolve_vendor`
- `ramp_rate_get_vendor_profile`
- `ramp_rate_compare_vendors`

The profile tool you found is `ramp_rate_get_vendor_profile`, and the one for comparison is `ramp_rate_compare_vendors`, with `vendors` in the plural. The remaining vendor tool is `ramp_rate_resolve_vendor`. Ramp Rate, the source of the `ramp_rate_` prefix, is the part of Ramp Data that covers vendor adoption, pricing, and switching trends.